# Design note: how Claude Code manages the context window

Claude Code is the layer around the Claude model that decides what context the model sees. Four of its behaviors shape the context window during a session.

**It adds material.** Alongside your messages, Claude Code inserts your CLAUDE.md files, your output style's instructions, the attribution lines for commits and pull requests, and a note whenever a file Claude edited earlier has changed on disk since. A rule that Claude follows without your having written it, a `Co-Authored-By` commit trailer for instance, may trace back to one of these system reminders.

**It defers material.** MCP servers connect Claude Code to external services, and their tool definitions are deferred by default. Tool search loads a definition on demand. Until Claude uses a specific tool, only tool names and server instructions occupy context.

**It condenses material.** As the session nears the auto-compact window, Claude Code compacts the conversation into a summary automatically. The summary retains your requests and key code snippets. Detailed instructions from the early part of the conversation may not survive, which is why persistent rules belong in CLAUDE.md.

**It stops when condensing fails.** A single file or tool output can be large enough that context refills immediately after each summary. In that case Claude Code gives up auto-compacting after a few attempts and shows a thrashing error instead of looping.

For a user, these behaviors differ in visibility. The thrashing error is displayed in the session, whereas an early instruction can drop out of a summary during a compaction that you never requested.